Last Tuesday Leilani checked her analytics team's zipped plugin collection, skimmed the output and closed the terminal. Now a colleague asks which plugins had problems, and she is looking for a way to pull the result up again.

There is none. Validate Plugin Marketplace Archive (`POST /v1/organizations/plugin_marketplaces/validate_archive`) returns a `PluginMarketplaceValidationReport`, whose `type` is always `plugin_marketplace_validation_report`. It says whether `marketplace.json` is well-formed, which plugins a synchronization into claude.ai would skip and why, and which plugins have warnings. It is a report and not a stored object, so nothing in it can be retrieved afterwards. The call also records nothing on the Compliance API activity feed. Leilani has to upload the archive again and save the response herself.

This Plugins API endpoint is available to Claude Enterprise organizations only, not to Claude Platform (Claude Console) organizations or organizations with HIPAA readiness enabled.